`expires_in_seconds` accepts a bounded range on Claude Files API uploads. The minimum is 3,600 seconds (1 hour) and the maximum is 7,776,000 seconds (90 days). Only whole numbers of seconds are valid, and the count starts at the upload. These two uploads with the Anthropic Python SDK (0.124.0 or later, no beta header) sit at the two ends of the range:

```python
shortest = client.files.upload(file=Path("report.pdf"), expires_in_seconds=3600)
longest = client.files.upload(file=Path("report.pdf"), expires_in_seconds=7776000)
```